**I grabbed a plugin someone else published, and it loads in Claude Code without a single error. But when I type `/`, none of its skills are there. Doesn't every plugin come with skills?**

No, a plugin may have no skills at all, and you can check what this one ships. Run `/plugin` in your Claude Code session, open the **Installed** tab, and open the plugin's details pane. That pane lists what the plugin contains.

If no skills are listed there, the plugin has none to offer when you type `/`, which explains the empty result. This check is meant for a plugin that another person published. If you installed it during the current session, run `/reload-plugins` first, then look at the details pane.